Priya runs a small advisory practice and spends part of every week clicking through shared document rooms, checking who opened what, and adjusting access. She wonders whether she could just describe these chores in a sentence and have them handled in conversation.

The DocSend connector, listed in the Claude marketplace, addresses this. It connects Dropbox DocSend to Claude so that a user can manage document workflows, analyze engagement, and take action using natural language. Its listing summarizes the purpose as "Manage data rooms, track engagement, and move deals forward with Dropbox DocSend in Claude."

To set it up, Priya selects "Add to Claude" on the marketplace listing. She can then phrase requests in ordinary words. The listing names four example workflows for the connector: M&A and due diligence, fundraising, sales, and financial services.